**Q: We have a pile of exports from different lab instruments, all in different file types. Is there something from Anthropic that can turn them into one standard format?**

Yes. The instrument-data-to-allotrope skill does this. It belongs to the bio-research plugin in Anthropic's GitHub repository anthropics/knowledge-work-plugins. The skill takes laboratory instrument output files in PDF, CSV, Excel or TXT form and converts them to one of two targets: Allotrope Simple Model (ASM) JSON, which is a standardized structure for instrument data, or a flattened 2D CSV table. It also supports auto-detection of instrument types, so it can work out from a file's contents which kind of instrument produced it.